The `middleware` request option of the Anthropic PHP SDK registers code that runs around every HTTP request the client sends. It accepts two forms. One is a callable whose parameters are the request and `$next`, which continues the chain. The other is an instance of a class implementing `Anthropic\Middleware`, whose `handle()` method has that same signature. This example uses a callable that forwards the request unchanged:

```php
use Psr\Http\Message\RequestInterface;
use Psr\Http\Message\ResponseInterface;

$passThrough = function (RequestInterface $request, \Closure $next): ResponseInterface {
    return $next($request);
};

$client = new Client(requestOptions: ['middleware' => [$passThrough]]);
```